**I've got a classic project open in Claude right now and want it gone. Which button am I looking for on this screen?**

Look next to the pin icon. With the project open, click the three dots ("..." button) beside the pin, select "Delete," and then click "Yes, delete" in the confirmation pop-up.

Once you confirm, the project is permanently deleted, and you can't restore it or its chats, files, and instructions. If "Delete" isn't offered because the project is archived, unarchive it first. If this is the original of a project you upgraded, keep it, because deleting it removes its chats from the new project as well.